While tidying a team's copy of the Zoom plugin for Claude, Tomasz sees two documents for the React Native Meeting SDK skill and wonders which one the skill starts from. He also has an app release coming and has copied method names from older notes.

The plugin's Meeting SDK React Native preflight runbook answers both points. The skill's entrypoint is `SKILL.md`. The runbook, `RUNBOOK.md`, describes itself as an operational convention that is recommended, and it is not a required skill file.

On the copied names, the runbook warns that SDK and API names can drift by version. Before release, Tomasz should validate the current names against the docs or the raw docs. It lists these raw-docs locations in the repository:

```
raw-docs/developers.zoom.us/docs/meeting-sdk/react-native/
raw-docs/marketplacefront.zoom.us/sdk/meeting-sdk/reactnative/
```